**How to connect an AI security server to Inference hooks**

Inference hooks, available to Claude Enterprise organizations, hold prompts and tool calls until your AI security server answers allow or deny. These steps register that server in claude.ai.

1. **Prepare the host.** The server needs an `https://` URL on port 443, on a publicly routable host, and it must answer without redirects. Use a domain you control. ngrok and similar reverse-tunnel services won't work, not even for testing, because Anthropic's network policy blocks them.

2. **Allow the feature.** Open **Organization settings**, go to **Data and privacy**, find **Inference hooks**, and turn on **Allow for your organization**. The settings page unlocks, and **Enforce verdicts** (the switch that starts inspection) is forced off, whatever its earlier value. Nothing is inspected until you turn it on yourself.

3. **Open the settings page.** It has no entry of its own in the settings navigation, and its breadcrumb reads **Data and privacy / Inference hooks**. With no endpoint saved, the page warns that prompts aren't being inspected yet, and **Enforce verdicts** remains off with a **Requires endpoint** badge.

4. **Save the endpoint.** Click **Configure**, type the address that receives verdict requests into **Endpoint URL** in the **Set up endpoint** dialog box, and click **Next**. Only `https://` URLs are accepted. After the save, the button reads **Edit**.

5. **Copy the signing secret.** That first save creates a webhook signing secret and shows it a single time. Store it securely before clicking **Next**, since you can rotate it later but never view it again. Your server uses it to verify the signature on each request it receives, and the connection test is one of those requests.